Two URLs that look the same at a glance are blocking a museum's audio-guide script writer. The one inside the service's identity token ends in a slash, and the one entered in the Claude Console does not. The Claude API answers `401` `authentication_error`, and the Console's **Authentication events** tab gives the reason `jwt_issuer_mismatch`.

The token is a JWT-SVID, the short-lived JSON Web Token that Idira Secure Workload Access (SWA) issues and that Workload Identity Federation exchanges for an Anthropic access token. Its `iss` claim should be the issuer URL that was registered as the federation issuer's `issuer_url`.

First confirm that `iss` is the issuer URL of your SWA trust domain. If it is, set `issuer_url` to that exact value, including any trailing slash. Decode the token locally to read `iss`, never in a web-based decoder, because it is a live credential.